**`Cloud sessions aren't available:` messages in Claude Code**

`Cloud sessions aren't available:` opens the message Claude Code (v2.1.296 and later) prints once the request for your organization's policy has failed. It applies when you start, resume, or message a cloud session from your shell with a flag such as `--cloud` or `--teleport`. The rest names the cause, such as a proxy that refused the request with HTTP 403, a server error, or credentials the API didn't accept. Do what that cause calls for, like checking the proxy or unsetting the named credential, then rerun the command.